**Honest question: what attack am I guarding against when an existing customer attaches Sign in with Claude to their account? Their session is valid.**

A valid session doesn't prove that the browser is in the right account. Someone can trick your user's browser into logging in to the wrong account, for example with an emailed sign-in link. If you then link Claude to that account, your user's later sign-ins go there.

So this case needs extra steps in the Sign in with Claude beta. Start from a CSRF-protected `POST` form that shows the account's verified email address, and confirm the account both when the form arrives and before the code exchange. Don't store the ID token's `sub` on an account only because the browser is logged in to it.